An office manager at a small architecture firm has several accounts and many calendars in BusyCal on her Mac. She remembers a site visit and a related to-do but cannot recall where she filed either one. Before changing anything, she only wants to look.

The BusyCal plugin for Claude, listed in the Claude marketplace, includes tools for browsing and searching. A tool here is a named action that the plugin makes available to Claude. For getting an overview, there are `list_accounts` and `list_calendars`. For searching, the plugin has `query_events` for events, `query_tasks` for tasks and the more general `query_items`. Two more tools in this group are `selected_items` and `open_item`.

Her site visit is an event, so `query_events` is the tool that fits it, while `query_tasks` fits the to-do.